`evaluation` is missing from a Claude Managed Agents (beta) tool use event in two cases. When the agent names a tool that is not enabled in the session, the server denies the call without evaluating a policy, leaving only `evaluated_permission: "deny"`. Sessions with async tools have their own rules for which of those calls have an event. Events recorded before the field was introduced lack it too: interpret `"allow"` on them as `always_allow` and `"ask"` as `always_ask`.